For months Tomasz, a self-employed electrician, has used Claude without paying to word quotes for customers. He now wants the paid version and was about to register a second account under another email address to get it.

A second account is unnecessary, because a free Claude user upgrades the account they already have to the Pro plan. Tomasz logs in to his free account, clicks his initials or name in the lower left corner, and selects "Settings". In Settings > Billing he clicks "Upgrade plan", then "Get Pro plan" on the upgrade page. He picks monthly or annual billing, enters payment information, and clicks "Subscribe". These are the same steps a brand-new user follows once their account has been created.